Single sign-on (SSO), when a GitHub organization requires it, adds a step to Claude's GitHub integration: each user must separately authorize the Claude app for that organization. Until a user does so, GitHub filters the organization's private repositories from that user's view, even though the connection is otherwise working and shows as connected. When Claude detects this state, the repository picker displays a banner prompting the user to authorize SSO.